Knowing only a session ID, a Go program can still find out which resources, attached files for example, a Claude Managed Agents (beta) session holds. It sends the context, that ID and an empty params struct, and receives `Data` entries giving an `ID` and a `Type` per resource. The Anthropic Go SDK method for this is `client.Beta.Sessions.Resources.List`, and the example groups the IDs by type.

```go
listed, err := client.Beta.Sessions.Resources.List(ctx, session.ID, anthropic.BetaSessionResourceListParams{})
if err != nil {
    panic(err)
}
byType := map[string][]string{}
for _, entry := range listed.Data {
    key := fmt.Sprint(entry.Type)
    byType[key] = append(byType[key], entry.ID)
}
```